**Six `workflow_run` event types and what each group tells you**

`workflow_run` events let a Claude Managed Agents (beta) client rebuild a workflow run, the execution of a program an agent wrote to run many agents. The six types, as a Python list:

```python
run_event_types = [
    "workflow_run.created",
    "workflow_run.status_running",
    "workflow_run.status_idle",
    "workflow_run.status_ended",
    "workflow_run.phase_started",
    "workflow_run.phase_ended",
]
```

The first four give the run's state and the last two rebuild its progress. A run with no status event yet hasn't started running. One caution applies: a run paused after an interrupt might still show as running.